Homeowners chat with a renovation-quote agent, leave to measure a room, and return much later. To avoid paying for the gap, the developer has been sketching a timer that shuts down quiet sessions.

Claude Managed Agents already meters that way. Session runtime costs $0.08 USD per session-hour, is measured to the millisecond, and accrues only while the session's status is `running`. Time spent `idle` (waiting for your next message or a tool confirmation), `rescheduling` or `terminated` does not count. A two-hour conversation with 15 minutes in `running` costs $0.02 USD in runtime, plus tokens.

Async tools are the exception to watch. A session with async tools stays `running` while other work continues, even when a tool call is waiting for your answer, so that wait is billed. On Amazon Bedrock, AWS bills sessions, and this rate doesn't apply.